A technical writer, Chen Wei, is assembling a timeline of Model Context Protocol community activity for an engineering newsletter. He has an entry for the group that debates the hints attached to tools, but the date column is empty and he does not want to guess.

The date he needs comes from the charter's changelog: the initial charter of the MCP Tool Annotations Interest Group was dated 2026-04-20. That is April 20, 2026, and the changelog entry reads "Initial charter". To describe the group accurately beside the date, Chen Wei can note that it is an Interest Group with two facilitators serving an initial term, Sam Morrow of GitHub and Robert Reichel of OpenAI. It evaluates existing and proposed tool annotations and produces recommendations, leaving binding specification changes to the SEP process.